**Q: Which config keys per cloud provider for the Claude Office add-in manifest?**

The manifest command of the claude-for-msft-365-install plugin needs only the keys for the cloud path you use, not all of them.

- **Vertex:** `gcp_project_id`, `gcp_region`, `google_client_id` and `google_client_secret`.
- **Bedrock:** `aws_role_arn` and `aws_region`.
- **Foundry:** `azure_resource_name` with `azure_api_key`, or, for a keyless setup, `azure_resource_name` plus Entra, Microsoft's identity service.
- **LLM gateway:** `gateway_url`, `gateway_token`, `gateway_auth_header` and `gateway_api_format`.

One case adds keys from another row. A gateway configured with `gateway_api_format=vertex` also takes `gcp_project_id` and `gcp_region` alongside the four gateway keys.